**Q: Why does R&D spend get so much attention in the S&P Global Corp Dev tear sheet?**

According to the S&P Global tear-sheet skill in Anthropic's financial-services repository, corporate development (Corp Dev) teams want to understand how much the target invests in intellectual property. For that reason the skill calls research and development (R&D) "especially important for Corp Dev" and includes R&D expense in the financials query, which reads:

```
[Company] annual income statement revenue gross profit EBITDA operating income net income capex free cash flow R&D expense total debt cash and equivalents last 4 fiscal years
```

The raw values from this query, R&D expense among them, are written to `/tmp/tear-sheet/financials.csv`.